Mei, a graduate student writing a small research script, wants Claude to consult the internet while it drafts literature summaries. She isn't sure what to add to her API call or which labels she is free to choose.

The feature she needs is the web search tool in the Messages API, and adding it takes one entry in the `tools` list:

```json
"tools": [
  {"type": "web_search_20260209", "name": "web_search"}
]
```

The two fields do different jobs. The `type` picks the version of the tool. The value shown, `web_search_20260209`, is the one used in a Claude Academy demo recorded in September 2026 on Claude Sonnet 5 (`claude-sonnet-5`). Because the tool reference lists the current versions, Mei should copy her `type` value from there. The `name` isn't hers to choose: it is always `web_search`.